**The four steps of an MRTR exchange**

The Multi Round-Trip Requests (MRTR) flow in the Model Context Protocol (MCP) 2026-07-28 specification proceeds as follows:

1. The client sends an initial request with the parameters needed for the operation.
2. The server determines that it needs additional information and responds by asking for it.
3. The client gathers that information from the user or other sources, then retries the original request with the information included.
4. The server determines that it has enough to complete the operation and responds with the final result.